**Q: I'm new to Anthropic's Small Business plugin. If I ask it to hook Claude up to some tool my shop uses, how does it decide where to look first?**

The plugin's build-connector skill has a reference file, `discovery.md`, that gives Claude a fixed search order. Claude native connectors come first, then Zapier connections, then a documented API from the vendor. The file tells Claude to stop once a section turns up a match and skip the remaining paths. The API check is an exception: it only supplies context, so the search continues from there to scheduled exports. The reasoning behind searching before building is stated in the file: "Most of the time something already exists, and finding it takes ten minutes against an hour of building."